**Comparison: four kinds of missing data in the S&P Global funding-digest skill**

A blank in funding data can mean different things, and the funding-digest skill (S&P Global plugin, anthropics/financial-services repository) has Claude treat each meaning differently on its one-slide deal flow digest.

| Situation | What it means | Treatment |
|---|---|---|
| Subsidiary | The company is owned by a parent and has zero independent funding rounds | Note it as "acquired/subsidiary"; do not report "no activity" |
| Defunct company | It still resolves in S&P Global but will never have new activity | Check `references/sector-seeds.md`, which flags these, before including it |
| Quiet sector | The sector had zero funding rounds in the period | State it on the slide |
| Undisclosed valuations | Deals happened, but most lack pre-money and post-money figures | Annotate the footer, show "—", swap a stat card |

The first two rows concern individual companies. The skill names DeepMind, GitHub, Instagram, WhatsApp, YouTube and BeReal as subsidiaries, and it gives Convoy, which shut down in October 2023, as its example of a defunct company.

A quiet sector is a finding in its own right, because the skill holds that absence of activity is itself informative. The wording it prescribes is "No transactions recorded in [Sector] during the period".

Sparse valuations change the slide's layout. When pre-money and post-money figures are undisclosed for most transactions, a footer annotation records the data limitation, the affected table cells show "—", and the Avg Pre-Money card at the top of the slide is replaced with another metric, such as Median Round Size.